Microsoft Foundry (hosted on Anthropic) shares its preserved thinking availability with Amazon Bedrock (bedrock-runtime) and Claude Models on Google Cloud (Google managed). All three offer the feature in the Messages API for Claude Fable 5.2, Claude Mythos 5.2, Claude Fable 5.1, Claude Mythos 5.1, Claude Opus 5.6, Claude Opus 5.5, Claude Sonnet 5.6, Claude Sonnet 5.5, and Claude Haiku 5.5. Preserved thinking determines which thinking blocks from earlier turns Claude can use after your code returns them. None of the three has a Managed Agents listing for it.